**Ordering the pair policy in `managed.policies`**

The `managed.policies` list in Claude apps gateway's `gateway.yaml` is order-sensitive: by default, the gateway uses the first policy whose `match` fits the developer. A policy for a two-team pair group therefore goes above the policies for the individual teams. Its `availableModels` allowlist must contain both teams' model ids, as in this entry:

```yaml
- match: {groups: [team-platform-and-data]}
  cli: {availableModels: [platform-claude-opus-4-8, data-claude-opus-4-8], enforceAvailableModels: true}
```